Every Mother's Day, a florist's card-message writer sees a surge of orders. Its developer assumes that a second route to Claude through AWS would be pointless as a backup, reasoning that everything reached through AWS must share one supply and one set of limits.

The assumption doesn't hold. Claude Platform on AWS uses a capacity pool that is separate from Amazon Bedrock's and from the first-party Claude API's. Workloads can run on more than one of these platforms and fail over between them, so the florist could send orders to Claude Platform on AWS and switch to Bedrock or the first-party API when needed.

Limits are handled by different parties too. Anthropic manages rate limits and quotas for Claude Platform on AWS, while AWS manages them for both Bedrock offerings, `bedrock-mantle` and `bedrock-runtime`. Holiday planning means checking each route's limits separately.